**Filling in the lifetime column of an architecture chart**

While charting where data lives in a bike-share analytics tool, a developer reaches the intermediate ride tables and summaries that Claude's scripts write, and needs a lifetime to put beside them.

The tool uses programmatic tool calling on the Claude API with Claude Sonnet 5.5, so Claude's Python calls the ride-data tools from a container (code execution tool version `code_execution_20260120` or later). This feature is built on the code execution infrastructure and uses the same sandbox containers. Container data, which includes execution artifacts and outputs, is retained for up to 30 days.

"Up to 30 days" is the figure for the chart, and it covers both the files a script writes and the outputs it produces. Programmatic tool calling is not eligible for zero data retention.